**Where the accounts and the cursor sit in the response**

Code that parses a list of service accounts from the Claude API has two things to read: the accounts themselves and an indication of whether more remain. The accounts arrive as an array of ServiceAccount objects under the key `data`. The continuation signal is a string cursor, or null at the end, under the key `next_page`. Those two top-level fields make up the response of `GET /v1/organizations/service_accounts`, the List Service Accounts endpoint, which is called with an `org:admin`-scoped OAuth access token rather than an Admin API key.